The AI for Science Program review schedule is monthly: Anthropic evaluates submissions on the first Monday of each month. This cadence helps Anthropic manage the program, which awards free API credits to scientific researchers, in a sustainable way. The schedule does not have to hold up anyone's work. If the timeline poses a significant obstacle, the applicant is free to purchase API credits in the interim.